**Tired of remembering to refresh**

Jonas freelances on web projects and keeps a Claude Code mod, a plugin that draws interface, with a dozen buttons. Each callback changes a module variable and then calls `$.ui.invalidate('ui.render')` so the pane repaints. Twice now he has forgotten that line and shipped a button that seemed dead.

Moving those values into `$.state` removes the chore. `$.state` is the mod's session-long reactive storage: a `ui.render` hook that reads a value subscribes to it, and writing the value redraws the render sites (panes, the band above the prompt, and so on) that read it. No `$.ui.invalidate` call is needed for such a value.

The exemption applies to values kept in `$.state`. Anything Jonas leaves in a plain module variable still needs the explicit call, because Claude Code can't tell when that variable changes.